# Decision guide: four user profile errors in the Claude API

User profiles are the records that a platform creates in the Claude API for its end customers. Four error codes concern them, two with HTTP status 400 and two with 403. Each code is also given as `error_code` inside the error's `details` object.

## If the status is 400

**Is the code `user_profile_required`?** The request set `billing_policy.bill_to` to `"user_profile"` without naming any profile. Put the profile that should be billed in the `anthropic-user-profile-id` header.

**Is the code `user_profile_not_found`?** The request depends on a profile that either does not exist in the organization or is no longer active. There are two places to look. The request may name the profile directly by ID, or it may name a resource that is bound to the profile, such as an External Key. A request can therefore receive this error through a resource even when it contains no profile ID.

## If the status is 403

**Is the code `user_profile_billing_not_authorized`?** One of two things is true. Either the customer whom the profile represents has not authorized you to bill them, or the authorization that your request's credential uses has ended. The response does not tell you which one it is.

**Is the code `user_profile_not_billable`?** The profile on the request cannot be billed. No more specific code comes with the response, and the reason is not stated.

## Summary

| Code | Status |
|---|---|
| `user_profile_required` | 400 |
| `user_profile_not_found` | 400 |
| `user_profile_billing_not_authorized` | 403 |
| `user_profile_not_billable` | 403 |

The 400 errors concern a profile that was not named or could not be found as an active one. The 403 errors concern billing a profile that the request does have.